`org_cowork_remote_enabled` and `org_cowork_remote_disabled` are activity types in the Claude Compliance API feed at `GET /v1/compliance/activities`. Both concern running Cowork in the cloud. `org_cowork_remote_enabled` records that it was enabled for the organization, which allows members to run Cowork sessions in Anthropic-hosted remote environments. `org_cowork_remote_disabled` records that it was disabled, after which members can no longer run sessions in those environments.